**`executeAuthorizedChain(operations, accessToken)`**

`executeAuthorizedChain` is an example backend function in the Zoom plugin's authorization-patterns reference that runs a series of Zoom operations after validating permissions. It obtains the token's scopes through `getTokenInfo`, splits the scope string on spaces, and throws if `validateChainPermissions` reports a failure.

```javascript
  const tokenInfo = await getTokenInfo(accessToken);
  const tokenScopes = tokenInfo.scope.split(' ');
  
  // Validate all permissions upfront
  const validation = await validateChainPermissions(operations, tokenScopes);
  if (!validation.valid) {
    throw new Error(validation.message);
  }
```

Operations then execute in sequence. Each `op.execute` receives the access token and the accumulated results, and each step is recorded as `{ name, success: true, data }`.